`_handle_api_error`, the example error formatter in the Python MCP server guide of Anthropic's mcp-builder skill, checks first whether the exception is an `httpx.HTTPStatusError`. If it is, three status codes get their own messages: 404 for a missing resource, 403 for denied permission and 429 for an exceeded rate limit. Any other status produces a general message that ends with the code.

```python
if isinstance(e, httpx.HTTPStatusError):
    if e.response.status_code == 404:
        return "Error: Resource not found. Please check the ID is correct."
    elif e.response.status_code == 403:
        return "Error: Permission denied. You don't have access to this resource."
    elif e.response.status_code == 429:
        return "Error: Rate limit exceeded. Please wait before making more requests."
    return f"Error: API request failed with status {e.response.status_code}"
```